A finance director, Rosalind, reviews a proposal to replace one AI assistant with a supervisor agent and several specialists for due diligence on acquisitions. The projected token usage, the volume of text the models process, is much higher, and she wants to know when that spending makes sense.

Anthropic's guide "Building Effective AI Agents" acknowledges that multi-agent systems consume significantly more tokens than single interactions. It argues that the economics still favor hierarchical systems, where a supervisor coordinates specialists, because the performance gains justify the cost for high-value, complex tasks that either require specialized knowledge or exceed what fits in a single agent's context limits. Rosalind can test the proposal against those conditions: whether the work is valuable and complex, and whether it needs specialist depth or overflows one agent's context.